**Checking Salesforce credentials and finding supported versions**

A quick way to confirm that authentication to a Salesforce org is working is to ask the REST API for the resources of one version. The salesforce plugin in Anthropic's claude-tag-plugins repository recommends this as an auth sanity check, and the request is `GET /services/data/vXX.0/`, with a real version such as `v66.0` filled in. When the question is instead which versions the org supports at all, the version segment is dropped from the path, leaving `GET /services/data/`, which returns the full list.

```
GET ${SALESFORCE_INSTANCE_URL}/services/data/v66.0/
Authorization: Bearer ${SALESFORCE_ACCESS_TOKEN}
```